# Troubleshooting: the user accepted an MCP URL elicitation, but no final result came back

**Applies to:** Model Context Protocol (MCP) clients implementing URL mode elicitation under the 2026-07-28 specification. In URL mode, a server asks the user to open an external URL and finish an interaction there, outside the client.

**Symptom.** The user agreed to open the URL, the client retried the original request with this result, and the server answered with a second `InputRequiredResult` (the result type that signals more input is needed):

```json
{
  "action": "accept"
}
```

**Cause.** In URL mode, `accept` records the user's consent and nothing more. It does not say that the interaction has finished. The work happens out of band, and nobody tells the client the outcome directly.

**What the server is doing.** On each retry, the server checks whether the out-of-band interaction is done. It learns this from the `requestState` value that the client echoes back, or from state it has stored itself. A completed interaction yields the final result. Otherwise the server can respond with another `InputRequiredResult`, which is permitted behavior.

**What to fix in the client.**

- Stop treating `accept` as a completion signal.
- Echo the server's `requestState` when retrying.
- Offer manual controls. Clients SHOULD let the user retry the original request, cancel it, or otherwise go back to interacting with the client.

**What not to look for.** No new client credential results from this exchange. The MCP client's bearer token stays the same during URL mode elicitation. The client's only responsibility is to give the user context about the elicitation URL that the server wants opened.